Portfolio Rebalance Review is one of the uses named for the Financial Advisors plugin on the Claude marketplace. It corresponds to the plugin's task of reviewing portfolios for rebalancing. The listing illustrates it with a single example prompt: "Show me which households have drifted from their target allocation this quarter." The request is framed by household and limited to the current quarter.